Someone searching Claude Code's login menu for Google Cloud's Agent Platform will find it listed under its older name. The menu appears as the login prompt after running `claude`, or, for a person already signed in, after running `/login`. From there the path has two selections. The first is **3rd-party platform**, and the second, which stands for Agent Platform, is the entry labeled **Google Vertex AI**.